**Q: If I compact in the background on the Claude API, the user keeps chatting while the summary is written. How do I swap it in without losing those new turns?**

Record how many messages the summary covers, and replace only those. Once the prompt passes your chosen size, submit the on-demand summary request in a background thread on a copy of the history. In this Python code, `pool` is a `ThreadPoolExecutor`, and `summarize` sends the request with the `compact-2026-09-04` beta and `compaction={"type": "summarize"}`:

```python
pending, held = pool.submit(summarize, system, list(history)), len(history)
```

Before a later turn, check that the result is done and has `stop_reason == "compaction"`:

```python
if pending and pending.done():
    summary, pending = pending.result(), None
    if summary.stop_reason == "compaction":
        history[:held] = [{"role": "assistant", "content": summary.content}]
```

Messages added after position `held` stay in place after the summary.